# The Workspace Service in the Anthropic Go SDK

The Anthropic Go SDK (`anthropic-sdk-go`) puts workspace administration under `client.Organization.Workspaces`. The service has five methods: `New`, `Get`, `Update`, `List` and `Archive`. Each one takes a `context.Context` first and returns an `error` last.

**Creating and reading.** `New` accepts an `anthropic.OrganizationWorkspaceNewParams` body and sends POST /v1/organizations/workspaces. `Get` needs only the workspace ID as a string and sends GET /v1/organizations/workspaces/{workspace_id}. Both hand back `*anthropic.Workspace`.

**Changing.** `Update` takes the workspace ID followed by an `anthropic.OrganizationWorkspaceUpdateParams` body. The request is a POST to /v1/organizations/workspaces/{workspace_id}, the same path that `Get` reads, and the result is again `*anthropic.Workspace`.

**Enumerating.** `List` takes an `anthropic.OrganizationWorkspaceListParams` query and sends GET /v1/organizations/workspaces. It is the one method of the five whose result is not a single workspace. It returns `*pagination.Page[anthropic.Workspace]`.

**Archiving.** The service has no `Delete` method. It has `Archive`, which takes the workspace ID, sends POST /v1/organizations/workspaces/{workspace_id}/archive and returns `*anthropic.Workspace`.

```go
client.Organization.Workspaces.New(ctx context.Context, body anthropic.OrganizationWorkspaceNewParams) (*anthropic.Workspace, error)
client.Organization.Workspaces.Get(ctx context.Context, workspaceID string) (*anthropic.Workspace, error)
client.Organization.Workspaces.Update(ctx context.Context, workspaceID string, body anthropic.OrganizationWorkspaceUpdateParams) (*anthropic.Workspace, error)
client.Organization.Workspaces.List(ctx context.Context, query anthropic.OrganizationWorkspaceListParams) (*pagination.Page[anthropic.Workspace], error)
client.Organization.Workspaces.Archive(ctx context.Context, workspaceID string) (*anthropic.Workspace, error)
```

The two methods that act on the collection path, `New` and `List`, take no ID. The three that act on one workspace take `workspaceID` right after the context.